Reading every Claude Academy enrollment (a member's record in a course) takes no manual paging code in Anthropic's Python SDK. A `for` loop over the list result requests further pages whenever it needs them:

```python
client = anthropic.Anthropic()

for enrollment in client.organization.academy.enrollments.list(
    order_by="updated_at", order="asc", limit=1000
):
    print(enrollment.status.type)
```

A Claude Enterprise organization may therefore see this Admin API loop yield more than 1000 items. The value 1000 is the size of one page, which is what `limit` controls.